Two founders of a small travel-planning startup want an agent available to their users by next week. Neither has ever operated a cluster, and one of them wonders whether they should learn container orchestration first.

The Kubernetes guide in the Claude Agent SDK hosting cookbook (anthropics/claude-cookbooks, `claude_agent_sdk/hosting/kubernetes`) addresses this before any setup begins. It advises anyone who just wants a hosted agent without running infrastructure to use Anthropic's managed option, and points to the Hosting overview for it. The guide itself is meant for teams that need the agent on their own Kubernetes cluster, and it names three reasons: regulated environments, an existing platform, and custom networking. The founders have none of these, so the managed option is the advice that applies. A company already running its services on Kubernetes would be the intended reader.